Sign-in to a fleet-maintenance MCP server keeps failing for a bus operator's staff. Administrator Noor traces it to the identity provider, which refuses the extra parameter that Claude Desktop on 3P sends to name the server a token is meant for.

That parameter is OAuth's `resource`. Setting the boolean `oauth.omitResource` to `true` in the server's `managedMcpServers` entry makes the app send none. It should be used only when the identity provider rejects the parameter, as Noor's does.

The default ties the token to this one server. Once the parameter is gone, `scope` alone says which API the token is for. A scope for another app is accepted, and this server then receives a token meant for that app. Noor therefore checks that the scope names the fleet server's own app. The setting also requires `clientId` and exactly one sign-in server.